Hamza writes defensive code by habit. He wrapped his command checker in a try/catch that logs the problem and hands back an empty object. When the rules database went down, his agent's commands went unblocked, even though he had configured failures to stop them.

His checker is a `PreToolUse` hook in the Claude Agent SDK for TypeScript, a callback that runs before a tool call, and its matcher sets `onFailure: "block"` (TypeScript Agent SDK v0.3.317 or later; `on_failure="block"` in Python Agent SDK v0.2.177 or later). A callback that catches its own error and returns `{}` isn't failing: `{}` means no opinion. A guard should let the error propagate. With `lookupRules` standing for his own function:

```typescript
const checkPolicy: HookCallback = async (input, toolUseID, { signal }) => {
  try {
    await lookupRules(input);
  } catch (err) {
    console.error(err);
    throw err; // propagate so the action is blocked
  }
  return {};
};
```